Anthropic's post "Multi-agent coordination patterns: Five approaches and when to use them" (April 10, 2026) gives a sign that a message bus system should move to shared state. A message bus lets agents publish events that a router delivers to subscribers, while shared state gives agents a persistent store to read and write. The sign concerns why agents publish: if they are publishing events to share findings rather than to trigger actions, the post says shared state is a better fit.